Counting user turns in Office agent traces is a matter of counting root spans, since the Claude add-in for Microsoft Office sends exactly one per turn to your custom OpenTelemetry collector. That top-level span has SpanKind INTERNAL and holds the session's identity and the context of the open document. For Claude account sign-ins it also reports the status of MCP servers, which Bedrock, Vertex AI and gateway deployments lack. Its name is `agent.query`.